**The OIDC and SAML tabs in Claude for Government**

The **OIDC** and **SAML** tabs on the Claude for Government Identity and access page switch between the two single sign-on forms. Only one protocol is active at a time, so saving one form replaces the other. A saved configuration takes effect immediately and applies to everyone, including the administrator who saved it. After saving, **Test sign-in** checks the connection with the administrator's own account while they stay signed in. If single sign-on fails, Primary Owners and tenant administrators can use the emailed sign-in link.